**Q: I'm new to Managed Agents. When I fetch a thread's events, what comes back, and do I have to sort it myself?**

The beta List Session Thread Events endpoint in the Claude API (`GET /v1/sessions/{session_id}/threads/{thread_id}/events`) puts the thread's events in a response field called `data`. That field is an optional array, and each item in it is a `BetaManagedAgentsSessionEvent` object. The API orders the array by `processed_at`, a timestamp such as `2026-03-15T10:00:00Z`, so you don't need your own sort to get the events ordered by that field. Next to `data`, the response has `next_page`, an opaque cursor for the next page of events that is null when nothing more remains.